To prepare for client renewals, an account executive has built a routine. She uploads a contract to a Claude conversation, asks for the key terms, has Claude pull recent emails, copies both answers into her notes and uploads a usage spreadsheet next. She is the glue between every step.

That routine reflects how Chat in Claude works mechanically. Chat is turn-by-turn and purpose-built for bounded exchanges and quick thinking. It can pull from a user's tools, but the user stitches the steps together. Claude Cowork, a mode in the Claude desktop app, sustains a whole piece of work: it pulls from many tools at once, runs through multi-step plans and returns the finished output. Uploading files to Chat can't fully close that gap.

She can put the contract and spreadsheet in a folder, point Cowork at it, connect her email and ask for a complete renewal brief.